A `role: "system"` message inside `messages`, which the Claude API accepts on supporting models for mid-conversation operator instructions, has placement rules on both sides. It must follow a user message, or an `assistant` message that ends in server-tool use. It must also be the last entry in `messages` or be followed by an `assistant` turn. It can never be `messages[0]`.

```typescript
// Valid: follows a user message and is the last entry
const messages = [
  { role: "user", content: "How do I read a JSON file?" },
  { role: "system", content: "Terse mode enabled - keep responses under 40 words." },
];
```